A developer in a Claude Enterprise organization who runs `/code-review` locally in Claude Code is making governed requests, although Code Review (research preview) runs on GitHub pull requests are not. The same split appears elsewhere. Using the Claude Security plugin in Claude Code or opening a session to fix a Claude Security finding is governed, and so is the text or upload a user provides to create a smart report. Governed here means subject to an allow or deny verdict from the organization's AI security server through Inference hooks.